**Q: A teammate says `read:org_audit` works for reading Safety Notices. My key has that scope, so what conditions apply?**

Your teammate is right only under certain conditions. On Claude Platform, a key with `read:org_audit` can read Safety Cases and Safety Notices when both of these hold:

* The beta Safety Cases API is available to the organization.
* The key's organization has a parent organization.

Even then, the key reads only its own organization's Safety Cases and Safety Notices, not those of other organizations under the same parent. If your organization has no parent, use a Console Admin API key created while the API is available. That key gets `read:compliance_review_cases`, which lists and reads both.